**New here. The text in my Claude Sonnet 4.6 thinking block reads like a recap. Did I turn on some setting by accident?**

You're seeing the default. The `thinking` parameter of the Claude API has a `display` field that sets what each `thinking` block returns. On Claude 4.6 and earlier models, Claude Sonnet 4.6 among them, it defaults to `"summarized"`, which puts a summary of the thinking in the block's `thinking` field.

The field works with both `type: "adaptive"` (Claude determines when and how much to think) and `type: "enabled"` (legacy manual extended thinking). You can state it explicitly:

```json
{"thinking": {"type": "adaptive", "display": "summarized"}}
```

Setting it yourself matters on Claude 4.7 and later models and Claude Mythos Preview. Their default is `"omitted"`, which leaves the block's `thinking` field empty.